**The Code Modernization pane keeps opening on its own. Can I make it appear only when I ask?**

Set the `panel` option to `command`, either in `/config` or under `pluginConfigs` in settings. That option of the Code Modernization plugin's early-access live progress pane takes three values:

- `auto`, the default, opens the pane by itself. While the pane is hidden, it draws the show bar, a row above the prompt that holds a **show pane** button.
- `command` opens the pane only when the button or the `/modernize-panel` command asks for it.
- `off` neither opens the pane nor draws the bar.

What you are seeing now is the `auto` behavior.